To find out which commands and reusable prompts are available in a Claude Code session in the Claude desktop app, you can browse them from inside the Code tab. The list covers the built-in commands, custom skills, and the skills that plugins provide. Two actions bring it up: typing the `/` character, or clicking the **+** button and choosing **Slash commands**.